Someone who wants one course that runs from API basics through to agents, with Amazon Bedrock as its setting, can find it on Claude Academy (academy.claude.com). The path starts with an overview of Claude models in the introduction, then moves through working with the API, evaluating prompts, engineering prompts, tool use, Retrieval Augmented Generation (RAG), Claude's features, the Model Context Protocol (MCP) and agents. That course is titled Claude with Amazon Bedrock.